**Q: My impression is that Capitec didn't agonize over picking Claude for its developers. Is that how they tell it?**

That matches the account from Capitec's Group CIO, Andrew Baker. In Anthropic's customer story on the South African bank, he said: "From a software development perspective, Anthropic was way ahead. The decision to use Claude wasn't even a decision." The judgment about Anthropic's lead is Baker's own. The story adds that once its guardrails were in place, Capitec let people choose their own tools. Engineers chose Claude Code, and many were asking for it before the bank rolled it out. HR, marketing and the rest of head office moved to Claude Enterprise the same way.